The head of research at a mid-sized drug company, Daniel, is deciding whether giving Claude access to compound and target data would help only his chemists or the wider department.

The ChEMBL connector in Claude, which reaches EMBL-EBI's database of bioactive molecules, is intended for six groups:

- Medicinal chemists analyze structure-activity relationships (SAR), optimize leads, and find structural analogs.
- Pharmacologists study mechanisms of action, polypharmacology risks, and off-target effects.
- Computational biologists and cheminformaticians build machine learning and QSAR models and run virtual screening.
- Drug discovery scientists identify validated targets and hit-to-lead starting points.
- Academic researchers investigate drug repurposing.
- Pharmaceutical project teams conduct competitive intelligence, assess target tractability, and evaluate ADMET liabilities early in development.

Most of these roles exist in Daniel's department, so the connector serves more than the chemistry bench.